Mid-conversation system messages, the `{role: "system", ...}` entries appended to `messages` in the Claude API, are model-gated: they work only on models that support them. Sending one to an unsupported model returns a 400 error with the text `role 'system' is not supported on this model`. The model id given to `client.messages.create` in the TypeScript SDK therefore has to name a supporting model.